The Go package `googlecloud` holds the beta client for Claude Models on Google Cloud (Anthropic managed). After `go get github.com/anthropics/anthropic-sdk-go/v2`, the constructor yields a `*googlecloud.Client` and an error:

```go
import "github.com/anthropics/anthropic-sdk-go/v2/googlecloud"

client, err := googlecloud.NewClient(ctx, googlecloud.ClientConfig{})
```

Projects that remain on the bare module path, meaning the one without `/v2`, run `go get github.com/anthropics/anthropic-sdk-go` (v1.83.0 or later) and import `github.com/anthropics/anthropic-sdk-go/googlecloud`. One path must be used for all imports; a mix does not compile.